**The Assignment required? setting: steps for the remote Microsoft 365 connector**

**Assignment required?** is a property of the **M365 MCP Server for Claude** app, the Microsoft Entra listing for Anthropic's remote Microsoft 365 connector app. To turn it on:

1. In the Microsoft Entra admin center, go to **Enterprise applications** and open **M365 MCP Server for Claude**.
2. Under **Users and groups**, add every user or group that uses the connector in Claude Desktop or claude.ai. People who only read count too.
3. Go to **Properties** and set **Assignment required?** to **Yes**.

The order matters because only assigned users can get a token for the app.